A front-end developer at a recruiting firm has a working interview scorecard built in JavaScript. Her manager asks whether it could live inside the Zoom window and know something about the call, and she needs to find out which library makes that possible.

The library is the Zoom Apps SDK, published on npm as `@zoom/appssdk`. It provides JavaScript APIs for web apps that run in Zoom's embedded browser, the browser inside the Zoom client where such apps load. According to the zoom-apps-sdk skill in the Zoom plugin of Anthropic's knowledge-work-plugins repository, the SDK has more than 100 methods, which the skill's API reference file, `references/apis.md`, lists by category. She adds the package to her project with one command:

```bash
npm install @zoom/appssdk
```

The SDK only functions inside the Zoom client, so her scorecard has to be opened there to use it.